If a reviewer spots a mistake after uploading findings on a Safety Case (Anthropic's request to investigate messages in Enterprise Frontier Safeguards, beta), a fix works only while Anthropic hasn't yet read a valid version. Once it has, that answer is final. A malformed upload raises a different problem: no error comes back from Anthropic, so catching it is the team's job. Both behaviors apply to the response file written under `review-responses/`, which should be checked against the rules for a valid file.